**Our nightly job just prints whatever the Claude tool runner hands back at the end. Is there a field that flags a response that didn't follow my schema?**

Yes, on models later than Claude 5.5. A schema mismatch is rare, but when one happens those models can report it through the stop reason, the value on each message that says why Claude stopped generating. The value to look for is `schema_enforcement_failed`, and the place to look is the final message from the tool runner, the beta SDK helper that runs the tool-calling loop for you. In the Python SDK:

```python
final_message = runner.until_done()
if final_message.stop_reason == "schema_enforcement_failed":
    print("Output did not match the schema")
```

Run this check before your job treats the message content as a valid result.